**Q: So my shell loop over `ant beta:sessions:events stream` ended, I assumed the agent had finished, and it turns out the task is half done. The loop breaks on `session.status_idle` or `session.status_terminated`. What happened?**

An idle Claude Managed Agents session may be waiting on you. A loop written that way stops at `session.status_terminated` or at the first `session.status_idle`, whatever the reason. That includes an idle with `stop_reason.type: requires_action`, for example a tool call paused for approval.

You can answer the paused call with the Anthropic CLI's beta `connect` command, which attaches an interactive terminal to the existing session:

```sh
ant beta:sessions connect "$SID"
```

With your session ID in `$SID`, the input line shows **Allow tool call?** and offers **Yes**, **No**, or **No, and tell the agent why**.